**For the reference docs in my claude-tag-plugins plugin, I figured I could take the vendor's API pages and reword them a bit. That avoids copying, so it's okay?**

Rewording is not a safe route. The contributing guidelines for anthropics/claude-tag-plugins require the reference docs, the files under a plugin's `references/` directory, to be original summaries of the vendor's API and not verbatim copies of vendor documentation. The stated reason is that vendor docs, such as those of Atlassian, Salesforce and Snowflake among others, carry restrictive terms, and the guidelines warn that "even substantial paraphrase can be an issue." What they ask for is a summary of the shape of the API, written in your own words.